**Can I overwrite the existing connect token Secret when moving a Helm install of a Claude Enterprise MCP tunnel to the correct tunnel ID?**

The procedure creates a new Secret instead. Start by recording the old Secret's name, which is the current value of `tunnel.connectTokenSecret`. Then run this command and enter the connect token that an Owner provided from the correct tunnel's page:

```bash
(
  printf 'Connect token: '; read -rs TOKEN; echo
  [ -n "$TOKEN" ] && printf %s "$TOKEN" |
    kubectl -n mcp-tunnel create secret generic "tunnel-connect-$(date +%Y%m%d%H%M)" \
      --from-file=connect-token=/dev/stdin
)
```

`kubectl` prints the new Secret's timestamped name, and you set `tunnel.connectTokenSecret` to it. Substitute your install name if it isn't `mcp-tunnel`. None of this is needed if the install's connect token is already on the correct tunnel's page.